**I'm fairly new to this. Once Claude gives me a playground from the Playground plugin, I assume my choices get sent back to Claude on their own as I click around. Is that how it works?**

No, you carry the result back yourself. A playground from Anthropic's Playground plugin is a self-contained HTML file with controls, a live preview and a prompt output, and the workflow has three steps. First you adjust the controls. Then you explore visually, using the live preview to see what your settings produce. Last, you copy the generated prompt back into Claude, using the copy button on the prompt output at the bottom of the page. The copied prompt is the handoff between the playground and Claude.